**What temperature applies when none can be sent?**

The answer is 1.0. On Claude API version `2026-10-21` a request has no sampling fields, and the defaults for `temperature`, `top_p` and `top_k` take effect. An application that never set them on `2023-06-01` therefore sees no shift in sampling. Neither does one that calls Claude 4.7 or a later model, since those models were limited to default values before the version change.